**Shared result builder defaults is_error to false**

*All our tool results go through one function that always fills in `is_error`. Since adopting async tools on the Claude Messages API, even successful results fail. Surely `false` is harmless?*

It counts. Any `tool_result` block with both fields returns a 400, `` `status` and `is_error` cannot be sent together ``, whatever the value of `is_error`. Keep `status` and remove `is_error`. Report a failure with `status` alone:

```json
{"type": "tool_result", "tool_use_id": "toolu_01", "status": "failed", "content": "Upload rejected: disk full."}
```

A failed result's `content` must be non-empty text that says what failed. If an SDK helper is what adds `is_error`, build the `tool_result` block yourself without the helper.